The next-steps decision tree is how the `demand-received` skill, in Anthropic's claude-for-legal litigation-legal plugin, tells Claude to close a triage of an inbound demand letter. The tree is defined in the `## Outputs` section of the plugin's CLAUDE.md. It has five default branches: draft the X, escalate, get more facts, watch and wait, and something else. These are "a starting point, not a lock-in," and Claude is told to customize the options to what the skill just produced. The lawyer picks the branch.